The Cyber Verification Program has access levels, and some of them can be ruled out when a company links an internal organization (its separate organization for staff use of Claude) for Enterprise Frontier Safeguards (EFS), which is in beta. A company that plans to apply for one of these access levels should ask its Anthropic account team before linking.